`jwt_issuer_mismatch` and `jwt_kid_not_in_jwks` are Workload Identity Federation failure reasons that both lead back to the issuer URL of an Idira Secure Workload Access (SWA) trust domain. For the first, check the token's `iss` claim: if it is the SWA trust domain's issuer URL, copy that exact value into the federation issuer's `issuer_url`, with any trailing slash. For the second, verify that the rule's issuer holds the SWA issuer URL rather than the Kubernetes cluster's. When that URL turns out to be correct, investigate key rotation and caching next.